**Test plan: fixtures for code that parses Claude web fetch output**

An application that calls the Claude Messages API with the web fetch tool, which lets Claude retrieve webpages and PDFs, receives each outcome as a `web_fetch_tool_result` block. Four groups of fixtures cover the shapes a parser meets.

*Fixture 1: a text page.* The block's `content` has type `web_fetch_result`. Assert that the parser reads `url` (the address fetched), `content` (a document block with the material) and `retrieved_at` (the retrieval timestamp).

*Fixture 2: a PDF.* The same three fields appear, but the document carries base64-encoded data:

```json
{
  "type": "document",
  "source": {
    "type": "base64",
    "media_type": "application/pdf",
    "data": "JVBERi0xLjQKJcOkw7zDtsOfCjIgMCBvYmo..."
  }
}
```

Assert that the parser does not treat `data` as readable text here.

*Fixture 3: a failure inside a success.* Serve this block with HTTP status 200, because that is how the API reports a tool error. Place more assistant text after it, since Claude receives the error and continues the turn.

```json
{
  "type": "web_fetch_tool_result",
  "tool_use_id": "srvtoolu_a93jad",
  "content": {
    "type": "web_fetch_tool_result_error",
    "error_code": "url_not_accessible"
  }
}
```

*Fixture 4: other codes.* Vary `error_code` in fixture 3. Its original value means an HTTP error prevented the fetch. Substitute `too_many_requests` (rate limit exceeded), `max_uses_exceeded` (the maximum number of web fetch uses was passed) and `unavailable` (an internal error). Add `content_too_large`, which has two causes: a fetched PDF would push the request past the PDF page or size limits, or content other than text, HTML or PDF doesn't fit in the context window.